**Design note: a tool-using agent with client-side refusal fallback in Java, C#, Go, or PHP**

*Goal.* An agent on the Claude API should move to a fallback model when a request ends in `stop_reason: "refusal"`. The beta SDK middleware does the retry. Its names are `BetaRefusalFallbackInterceptor` in Java, `BetaRefusalFallbackHandler` in C#, `betafallback.BetaRefusalFallbackMiddleware()` in Go, and `RefusalFallbackMiddleware` in PHP.

*Decision 1: no message threads.* A message thread is tied to one model. The middleware swaps `model` on a retry while leaving `thread` in place, so retrying a continue request fails with `thread_fingerprint_mismatch`. Requests go out without `thread`. Since the tool runner uses a thread unless told otherwise, its thread is turned off.

*Decision 2: history cleanup by language.* A handover between models leaves a `fallback` block in the turn, possibly after tool calls from the refusing model. Java, C#, and Go tidy such a turn automatically. Ahead of the final `fallback` block they discard thinking blocks, `connector_text`, all `tool_use` blocks, and any `server_tool_use` without a result. PHP does less: it removes unanswered `tool_use` blocks, on streaming requests. A PHP implementation therefore needs its own code to leave out the other blocks.

*Decision 3: state scope.* A `BetaFallbackState` records the position of the entry that took over, and any request sharing the state begins at that entry. The agent gets one state per conversation, so later tool rounds start on the entry that took over. A wider scope is also valid when several conversations should move together. Java passes the state with `RequestOptions.builder().fallbackState(state)`, and C# with `using (state.Use())`.